**I'm a bit lost. Zoom's mobile sample code has classes that say "LiveSDK" and "Virtual Assistant", but the docs keep saying "Virtual Agent". Which names should I trust?**

Don't take your naming from the samples. The virtual-agent skill of the Zoom plugin for Claude, a partner-built plugin in anthropics/knowledge-work-plugins, flags this exact mismatch in its samples validation: sample classes use "LiveSDK" and "Virtual Assistant", while the docs use "Virtual Agent". Its advice is to "Treat sample repos as implementation patterns, not canonical naming source." In practice, zoom/virtual-assistant-android-sample and zoom/virtual-assistant-iOS-sample are useful for seeing how things are built, such as waiting for the `zoomCampaignSdk:ready` event before registering the native bridge, but their class names aren't authoritative terminology.